Five recommendations are available for any reviewed dependency: comply with obligations, replace it with an alternative, remove it, get attorney review before shipping, or seek a commercial license from the vendor. That recommendation closes a block that opens with the heading `### [package@version] — [License]` and runs through the classification, a checklist of obligations for the deployment model, and a risk rating of Critical, High, Medium or Low. A sample checklist item reads:

```markdown
- [ ] [e.g., "If we modify and distribute, publish source of our modifications"]
```

This is the per-package template of the `oss-review` skill in the ip-legal plugin of Anthropic's claude-for-legal repository.